Fatima runs two remote MCP servers, one on the modern protocol era and one on the legacy era. Each publishes a JSON description claiming certain protocol versions, and she suspects that one claim is out of date.

Those descriptions are Server Cards, static documents that describe a remote MCP server before a client connects. The MCP Inspector web client, since version 2.21.0, tests the claim in the **Server Card** section of **Connection Info** for Streamable HTTP and SSE connections.

In both cases it reads the card's `supportedProtocolVersions`, but the live side depends on the era. On the modern connection, it compares against the `supportedVersions` from `server/discover`. On the legacy connection, it compares against the negotiated version. Any disagreement shows in the differences table, and the live value wins.